Halfway through a long refactoring session in Claude Code, Greta worries that the design decisions she made in the first hour may be summarized away when the conversation gets too long.

Her concern is compaction, in which Claude summarizes older parts of the conversation to free up space and some details get lost. The PreCompact hook fires before that happens. Anthropic's December 11, 2025 hooks article suggests using it to back up the full transcript, save important decisions or code snippets, or log session milestones. The matcher can be `"auto"` or `"manual"` to distinguish automatic compaction from user-triggered compaction. This example backs up the transcript before automatic compaction:

```json
{
  "hooks": {
    "PreCompact": [
      {
        "matcher": "auto",
        "hooks": [
          {
            "type": "command",
            "command": "/path/to/backup-transcript.sh"
          }
        ]
      }
    ]
  }
}
```